**I'm new to admin reporting and want a basic picture of Cowork adoption: messages, sessions, skills. Where do I look?**

Start with the `cowork_metrics` object on each row returned by List User Activity (`GET /v1/organizations/analytics/users`). The endpoint is available to Claude Enterprise organizations and needs an API key with the `read:analytics` scope. Four fields cover your question:

- `message_count`: messages sent in Cowork sessions
- `skills_used_count`: total skill invocations
- `distinct_skills_used_count`: how many different skills were used
- `distinct_session_count`: how many distinct Cowork sessions there were

Treat the two distinct counts with some care. When you query a date range they are approximate, typically within 2%, and on aggregated rows they are null where a distinct count cannot be computed.